**`claude install` and `claude update` defer the managed-settings prompt**

These two Claude Code commands changed behavior in version 2.1.246, released August 25, 2026:

```
claude install
claude update
```

When a managed-settings consent prompt was pending, neither command interrupted itself to show it anymore. The prompt was postponed until the user's next interactive session, where it appeared instead of in the middle of the command.